Warehouse pickers, buyers and marketing staff at a grocery delivery company all open the same Claude assistant, and its developer attaches every packaged workflow the company has to each request. A picker asking about substitutions ends up with campaign-planning procedures loaded too.

Those packaged workflows are Agent Skills, directories containing a `SKILL.md` file and any bundled files. On Claude Platform, the recommended way to organize them at scale is the role-based bundle: a group of Skills chosen for one organizational role, which keeps each user's active Skill set focused.

The developer defines one bundle for pickers, one for buyers and one for marketing, and the application sends the bundle that matches the signed-in person's role. The test for inclusion is strict. A bundle should contain only the Skills relevant to that role's daily workflows, so campaign planning stays out of the pickers' bundle.